**Q: Skill usage looks too low in the claude.ai dashboard under CMEK. Does the Claude Enterprise Analytics API return the complete figures?**

It doesn't, because the same changes apply to both. In a Claude Enterprise organization with customer-managed encryption keys (CMEK), admin analytics for skills and connectors leave out usage in chat, including chat in the unified Claude experience (which brings chat and Cowork together). They also hide the names of custom connectors, and a placeholder replaces the names of custom skills and custom plugins.

Two other analytics features are off regardless of your organization's settings: Claude smart reports, and Claude Code contribution metrics from GitHub, which are in beta.